Green, labelled On Track, is the first of three colors in the Green/Yellow/Red status framework of the stakeholder-update skill in Anthropic's product-management plugin. It means that work is progressing as planned, that no significant risks or blockers exist, and that commitments and deadlines are on track to be met. The skill says to use Green when things are genuinely going well, and not as a default.